A citation for every fact, one session for every question, and a read-only mount of the wiki: those three rules describe how agents answer once a document corpus has been distilled into markdown in a Claude Managed Agents memory store. The wiki is written during a separate build step, and the answering agents only read from it. This "Ask it" step is the second half of the knowledge-wiki quickstart, found in the anthropics/claude-quickstarts GitHub repository.